Midway through a chat, requests may stop carrying the `thread` field for good. In Python code that manages message threads by hand (beta `message-threads-2026-08-12`, short-lived conversation storage on the Claude Messages API), two events cause this. Either a create or continue request failed with `thread_unsupported_request`, or the conversation was replayed in full into a new thread and the very next continue returned `thread_not_found`. The user still gets an answer, since the same turn is re-sent unthreaded at once. A one-way switch records the decision:

```python
threaded = True  # False once this conversation can't use a thread
```